A prompt typed into Claude for Excel, PowerPoint, Word, or Outlook shows up at a custom OpenTelemetry collector only after its turn is over, not at the moment the user submits it. Four events close a turn: Claude finishing, the user pressing Stop, an error, or the user starting a new chat. The delay comes from how Claude for M365 delivers traces. Spans go out as they end, and the prompt is carried on the turn's root span, `agent.query`, which stays open until the turn closes.